A security company that wants to use Claude on its customers' systems can't do so on the strength of its first approval alone. Joining and getting approved covers only the company's own internal security work, which is the default scope. Serving customers, or building a product they use, takes a second application and a second approval, and that step comes only after internal-use approval. This two-stage arrangement is how Anthropic's Cyber Verification Program (CVP) separates internal use from external use.